**What does the triage output actually look like?**

*Before I run the Claude Cookbook vulnerability detection notebook, I'd love to know what comes back from triage. Just a yes or no per bug?*

More than that. In the sample run of that Python Claude Agent SDK tutorial (April 22, 2026, using `claude-opus-4-7`), triage returned a table with each finding's id, verdict, cited lines, matching threat, severity and notes. A duplicates check by root cause followed, then a coverage check against the threat model.

The target was `canary.c`, a small C file with planted bugs. All three findings were confirmed real and Critical: F-01 (heap overflow, lines 8-9), F-02 (stack overflow, lines 15-16) and F-03 (use-after-free plus heap pointer leak, lines 22-27). There were no duplicates to collapse, since each had its own root cause in a separate parser.